**Q: Am I right that Niteshift runs on Claude Code underneath?**

Yes, according to Niteshift. The company says that both Claude and the Claude Code harness power its cloud agent platform. Niteshift presents this as a division of labor: because Claude and the Claude Code harness power the platform, Niteshift can concentrate on providing a reliable cloud dev environment. The purpose of that environment, in Niteshift's words, is "to remove the bottlenecks for your agents." The same relationship shows in the Claude Marketplace listing, where Niteshift is labeled an "Agent Cloud Platform" that is powered by Claude.